Staff at an insurance broker log in to Windows with their work accounts every morning. When they connect Microsoft 365 in Claude Desktop on 3P (third-party deployment), they are asked to choose an account, and some call the help desk to ask which one.

Their administrator can remove that step on Windows with `microsoftAuthDefaultAccount`, an enum available since version 2.26454.0:

```json
{"microsoftAuthDefaultAccount": "enabled"}
```

With `enabled`, connecting Microsoft 365 uses the work account already signed in to Windows. The default, `disabled`, shows the account picker.

Two conditions must both hold. `microsoftAuthBroker`, the key that decides whether sign-in uses the OS identity broker or the browser, must not be `disabled`. And the `tenantId` of the `microsoft365` entry in `managedMcpServers` must be a tenant GUID, not `common`, `organizations` or `consumers`. Even then, some cases, such as a failed silent sign-in, still bring up the picker.